Private capital market intelligence from PitchBook can be brought into Claude through a Claude marketplace listing. PitchBook calls its intelligence industry-leading, and the listing sums up its aim in one line: "PitchBook data, embedded in the way you work." The listing's name is PitchBook Premium, and its address is claude.com/marketplace/plugins/pitchbook.